**Server-side fallback: one call or two?**

*Terse one. Go SDK, Claude Fable 5.2, server-side refusal fallbacks enabled. After a decline, does my code send a follow-up request to the backup model?*

Your code makes one call. With the beta server-side refusal fallback, a policy decline from Claude Fable 5.2 is re-served by the fallback model inside the same `client.Beta.Messages.New` call. You name the backup model in `Fallbacks`, for example `anthropic.ModelClaudeOpus4_8`, and send the `anthropic.AnthropicBetaServerSideFallback2026_07_01` beta alongside it.

Check your platform before counting on this. The behavior is documented only for the Claude API and Claude Models on Google Cloud (Anthropic managed). On other platforms, the Go SDK's client-side middleware in `lib/betafallback` is the route to use.